A user facing an outage might ask Claude to look into a failure, to assess its impact, to compare incidents happening at the same time, or to choose a mitigation or the people who should respond. Requests of this kind, about outages and active incidents, are investigated with context drawn from Rootly by one skill of the Rootly plugin in the Claude marketplace: incident-response.